Before writing a CSV exporter for finance or a spending-threshold alert from scratch, a developer working with the legacy Usage and Cost API can study detailed implementations of both. Others cover daily reports of token consumption, attributing costs to workspaces, and measuring cache efficiency for prompt caching. The API serves Claude Console organizations, and these implementations are found in the Claude Cookbook at https://platform.claude.com/cookbook.